**My change to the Anthropic SDK for Rust is tiny, just a small fix, and the tests pass locally. Can it be merged without anyone looking at it?**

It can't. The contributing guide for anthropics/anthropic-sdk-rust states the rule without exceptions: "All pull requests require review from at least one maintainer before merging." A small fix goes through the same review as a large change, and passing tests don't replace that step. One maintainer is the minimum number of reviewers that the guide sets, so your pull request has to wait until at least one maintainer of the SDK has reviewed it before it can be merged.